**Disable** and **Delete** on the API keys page of the Claude Console (`platform.claude.com/keys/api-keys`) are used in sequence to retire a legacy workspace key once its replacement is deployed. Disable the workspace key first. Confirm that the integration's requests still succeed, and delete the key only after that. Deleting is permanent, while a disabled key can be turned back on with **Re-enable**, except while **Allow creating new API keys** is turned off.